**Defaults, recommendations and hard limits in the launch-your-agent skill**

The launch-your-agent skill, which builds agents for founders on Claude Managed Agents, treats three kinds of constraint differently.

**Defaults** are where a build begins, and they change when the job calls for it. The default agent uses the newest Opus-class model, the complete `agent_toolset_20260401` toolset and the `always_allow` policy, and it runs in one cloud environment that has `unrestricted` networking and no added packages. The Outcome, which holds the task's rubric, starts with `max_iterations` at 3. That number rises toward 5–10 only for tasks that are genuinely hard to nail and only when the run cost is acceptable.

**A recommendation** is advice the founder may overrule. The skill's standing one is that v0, the first version, should be read/analyze/draft only. Write-actions into external systems, meaning send, post, merge, delete or place orders, usually ship in a later version behind an `always_ask` gate, after the founder has come to trust the output. The skill calls this a recommendation and not a rule. When a founder explicitly asks for a write-action in v0, Claude is told not to refuse: it states the recommendation and the reason, then wires the action gated, either with `always_ask` or as a sandbox/paper variant.

**Hard limits** cannot be negotiated. `max_iterations` has a maximum of 20. Live phone calls and sub-second real-time reaction are the skill's examples of things agents truly can't do, and Claude is told to say so honestly and reshape the request to the nearest thing that is achievable.

The skill also warns against blurring these categories. Gated write-actions and a UI built on top of the agent are both possible, and Claude is instructed not to undersell them.